**`citations_delta` shares an event type with `text_delta`**

`citations_delta` is a value of `delta.type` in streamed Claude Messages API responses. It has no event name of its own. It travels in `content_block_delta` events, exactly as `text_delta` does, and it is how citations reach a client that streams.

```sse
event: content_block_delta
data: {"type": "content_block_delta", "index": 0,
       "delta": {"type": "citations_delta",
                 "citation": {
                     "type": "char_location",
                     "cited_text": "...",
                     "document_index": 0,
                     ...
                 }}}
```